The marketing-claims-review skill in Anthropic's claude-for-legal product-legal plugin illustrates implied claims, which a reasonable reader infers though they are never stated, with three examples. "Finally, a secure alternative" implies that competitors are insecure, and the suggested fix is "Finally, security you can verify". Customer logos shown without context imply that those companies endorse the product; "Customers include..." is fine, while "Trusted by..." implies more. "Built for healthcare" implies HIPAA compliance and should be clarified or qualified.